**Decision guide: what to ask Claude to build**

An artifact is work that Claude builds beside the chat, with a page and link of its own. These questions help settle what to request.

*Will teammates edit it in Claude, or does it belong in another tool?* An artifact gives the team a page to share and edit inside Claude. When the goal is something to download or to take to PowerPoint or Google Docs, Claude can build a file or export instead, and that file is not an artifact.

*Do the numbers need to stay current?* A Claude Doc holds the figures as they stood when Claude pulled them, so getting the latest means asking again. For numbers that keep up, request a dashboard or a custom artifact that reads from connected tools: "Build a dashboard of this quarter's revenue by region from [the tool]." Dashboards (Claude Data) and connecting an artifact to tools require a paid plan: Pro, Max, Ultra, Team or Enterprise.

*Is the format already decided?* If so, name it. If not, describe the task and Claude chooses the kind.

*Does the work fit no standard kind?* Ask for it anyway. For something like a quiz or a planner, Claude makes a custom artifact.

*Is it a shared board for planning?* Claude Whiteboards, in beta on paid plans, is requested in the conversation like any other kind: "Start a whiteboard to plan our product launch."

A wrong pick is corrected by saying which format was intended. "Make this a Claude Slides deck" asks for the deck artifact, while "give me this as a file for PowerPoint" asks for a file.